**Too many questions, or none at all**

A language-learning app's engineer told her Claude Opus 4.6 coding agent to "ask before doing anything." She now approves every file edit by hand and wants the interruptions limited to steps that could do harm.

Anthropic's sample prompt for balancing autonomy and safety on Claude Opus 4.6 draws that line with two criteria: whether an action can be undone, and how much impact it could have. Local, reversible work such as editing files or running tests is encouraged. An action that is hard to reverse, touches shared systems, or could be destructive needs the user's answer first. She swaps her blanket rule for the sample's opening paragraph:

```text
Consider the reversibility and potential impact of your actions. You are encouraged to
take local, reversible actions like editing files or running tests, but for actions that
are hard to reverse, affect shared systems, or could be destructive, ask the user before
proceeding.
```